Members of an organization wait longer for each governed request once an outside service has to approve it first. The added delay is one round trip between Anthropic and that service, known as the AI security server in Inference hooks (available only to Claude Enterprise organizations). Because enforcement adds this round trip across the whole organization, verdict speed deserves attention during development, and a large deployment should be preceded by load testing of the server.